`summary.best_variant` holds the id of the winning version in a hillclimb/v2 `state.json`, the file behind a hillclimb eval report. It is optional, and in its absence the last entry of the `variants` array is assumed to be the winner. The baseline is determined by position: it is the first entry of that array.

```json
{
  "variants": [ { "id": "baseline" }, { "id": "v1" }, { "id": "v2" } ],
  "summary": { "best_variant": "v1" }
}
```

This fragment makes `v1` the winner; dropping the `summary` object would make it `v2`.